`query()` in the Python Agent SDK begins a new conversation with Claude Code each time it is called. Continuing an earlier chat is a manual step: pass `continue_conversation=True` or `resume` in `ClaudeAgentOptions`, the SDK's configuration object.

```python
import asyncio
from claude_agent_sdk import query, ClaudeAgentOptions


async def main():
    options = ClaudeAgentOptions(continue_conversation=True)
    async for message in query(prompt="Add logging to the server", options=options):
        print(message)


asyncio.run(main())
```

`ClaudeSDKClient` needs neither option, because it continues the chat automatically.